# Code review: a combined clearing and compaction config

A pull request adds beta context management to a Python agent on the Claude API that already uses the memory tool for saved notes. It combines tool-result clearing, which drops old tool outputs, with compaction, which summarizes the conversation.

```python
context_management={
    "edits": [
        {
            "type": "clear_tool_uses_20250919",
            "trigger": {"type": "input_tokens", "value": 200_000},
            "keep": {"type": "tool_uses", "value": 6},
            "clear_at_least": {"type": "input_tokens", "value": 30_000},
        },
        {
            "type": "compact_20260112",
            "trigger": {"type": "input_tokens", "value": 180_000},
        },
    ],
}
```

**Blocking: memory results are exposed.** This agent reads and writes memory, yet the clearing edit excludes nothing. Those reads and writes can be cleared like any other tool result, and the agent could then forget what it just stored. Add this line to the `clear_tool_uses_20250919` edit:

```python
"exclude_tools": ["memory"],
```

**Blocking: borrowed numbers.** With that line added, the block is identical to the pattern in the Claude Cookbook guide of March 20, 2026. Its 200,000 and 180,000 triggers, `keep` of 6 and `clear_at_least` of 30,000 were tuned so a demo would show every feature firing, and they were not offered as production settings. Please derive values from this agent's context growth.

**Correct: units.** `keep` counts tool uses, so its type is `tool_uses`. `clear_at_least` measures input tokens, so its type is `input_tokens`. Preserve that difference when changing the values.

**Correct: separate triggers.** Both edit types take a `trigger` shaped as `{"type": "input_tokens", "value": N}`. Each threshold applies to its own edit, so clearing and compaction can be retuned one at a time.